# Test plan: a parser for Claude API responses that contain thinking

Before a Messages API client ships with thinking turned on, its response parser should pass five fixtures. A thinking block is an entry in the response's `content` array. It has a `thinking` text field and an encrypted `signature`.

**Fixture 1: zero, one and several blocks.** A response may contain no thinking block, a single one, or a run of them. Each holds either reasoning or one progress update. The parser must not assume that the answer sits at a fixed index.

**Fixture 2: ordering.** When Claude thinks, the thinking blocks lead `content`, before any `text` or `tool_use` block. Add a server tool case too, because there further thinking blocks can appear after a tool result within the same response.

**Fixture 3: empty text.** This block must pass validation:

```json
{"type":"thinking","thinking":"","signature":"EqQBCgIYAhIM1gbcDa9GJwZA2b..."}
```

An empty `thinking` string is possible under every `display` setting, and the signature keeps the block valid. For streams, include an empty `thinking_delta` event inside a block that also receives text. The parser must not label that block empty.

**Fixture 4: redaction.** Reasoning that is partly redacted for safety can come back as a `redacted_thinking` block, which carries encrypted data and no text. Assert that it survives into the stored history, because it goes back to the API like any thinking block. A filter on type `thinking` loses it silently and breaks the turn. The parser should also keep it distinct from the empty `thinking` block that `display: "omitted"` produces.

**Fixture 5: history without thinking.** Under adaptive thinking, an assistant message that lacks a thinking block is valid, even when it came from a model or setting that didn't think. A client-side validator should let it through.